**Verification in the agentic loop**

Delba de Oliveira's Claude Code article "Building verification loops in Claude Code with skills", dated July 22, 2026, starts from the shape of a typical agentic coding session. According to the article, most such sessions follow a loop. The user asks for a change. Claude gathers context, takes action and verifies the results. If needed, it loops back to gather additional context.

Verification is how agents check their work before responding. The article says that Claude already handles some of it by observing the deterministic signals in a codebase: type checkers, linters, tests and runtime errors. Whatever Claude can't infer becomes the set of steps that a developer takes by hand to check a feature.

Those manual steps can be turned into verification loops. A verification loop is a repeating cycle in which an AI agent checks its own work by running tests, linters or custom checks, and fixes what fails before moving on. Claude Code lets a developer package such a loop as a skill, a markdown file of instructions. Every session then applies the same checks automatically, instead of relying on a human to remember them.

The article's stated aim followed from this. It explained how to encode the manual checks developers already perform as skills, so that Claude closes its own feedback loop and the developer can work on something else while it iterates.